If a translation specialist receives delegated tasks from a Claude Managed Agents (beta) agent but never appears in that agent's workflow runs, check where it is listed. Runs, which carry out multi-agent programs in the background, ignore the roster in `subagents.predefined_agents`. The fix is to name the specialist in `workflows.predefined_agents` as well. A Python example for the `multiagent_20261001` type, which Amazon Bedrock does not take:

```python
multiagent={
    "type": "multiagent_20261001",
    "subagents": {"type": "enabled", "predefined_agents": [...]},  # roster
    "workflows": {"type": "enabled", "predefined_agents": [...]},  # usable by runs
}
```